The beta Safety Cases API on Claude Platform on AWS controls access through AWS IAM. The calling IAM principal must be allowed two sets of actions: the IAM actions for Safety Cases, and the two AWS STS actions that every caller needs. The Compliance API has to be turned on as well. Because the Safety Case actions cover every workspace, limit which principals receive them.